For Claude to consult Kpler's maritime and commodities intelligence without any ability to change it, the connection has to be read-only, and the Kpler MCP connector is built that way. None of its operations can modify data in Kpler's systems, since all of them only read. The connector appears in the Claude marketplace as the plugin named Kpler.